A seasonal multiplier built on nine months of sales can look as solid as any measured figure, and real stock will be purchased on the strength of it. The business owner, meanwhile, understands the season better than the multiplier does and can be asked in a single line. That is the argument made by Anthropic's inventory-planner skill, part of the Small Business plugin, which calls such a factor "arithmetic performed on an assumption" and tells Claude to ask rather than compute when history is short.